**Worked example: a developer uses a claude.ai skill from the terminal**

Suppose a developer has enabled several skills and a plugin on her claude.ai account, and she now wants to work in Claude Code from the terminal.

1. She starts a Claude Code session signed in with the same account that she uses on claude.ai. Her enabled skills and her plugin sync to the session, so she has no second installation to perform and no pair of copies to keep matching.

2. She looks at the Skills list in Claude Code. The skills that came from her account are there, and each one is labeled "claude.ai sync".

3. During the session, she asks Claude to revise one of those synced skills, and Claude edits it. Claude Code then informs her that the change isn't saved to her claude.ai account and explains how she can save it there.

4. Later she decides that she doesn't want her claude.ai plugins synced to the terminal. She opts out by setting `syncClaudeAiPlugins` to `false`. Had she wanted to stop her skills from syncing instead, the setting to change to `false` would have been `syncClaudeAiSkills`.

The behavior in these steps is described in Anthropic's claude.com changelog entry "Your claude.ai skills and plugins come with you to Claude Code."